The operations lead at a furniture manufacturer saw Claude answer a space-history question with ease and wonders why her team should bother mapping relationships in internal project notes. Why not just ask?

The Claude Cookbook knowledge graph guide compares both approaches with `claude-sonnet-5-5`. An answer given without graph context draws on pretraining, and it may be correct for a famous topic such as Apollo 11. A graph-grounded answer, where the prompt includes the graph's edges as text triples, is traceable: every claim cites an edge, meaning a typed relation between two entities, that was extracted from a specific document.

Her notes are a private corpus that the model has no prior knowledge of, and there only the grounded answer works at all. Her team would extract entities and relations, serialize the relevant subgraph, and instruct the model to answer using only that graph while citing edges.